**Does a Managed Agents conversation vanish when the run ends? I'd like to look at one again next week.**

The transcript will still be there next week unless you delete it first. In Claude Managed Agents, a beta feature of the Claude API and Claude Platform on AWS, a session is a stateful resource. Its transcript persists until you, the developer, delete it, and the end of a run doesn't remove it.

The same holds when prebuilt self-hosted workers execute the session's tool calls. Cleanup is your job: a transcript you no longer want remains until you delete it. On the data handling side, Managed Agents is not eligible for zero data retention (ZDR), except for self-hosted Managed Agents under Legacy ZDR.